The final re-run of a measured latency search, the pass whose numbers are reported for a Claude API workload, can use eval tasks that were set aside earlier. Setting tasks aside carries a condition: the set-aside tasks and the remaining tasks must each be numerous enough for the chosen percentile. When that condition fails, nothing is set aside. The final re-run is then a fresh pass over the same tasks, and the report says so.